Rogo, a finance research platform powered by Claude, can be bought through the Claude Marketplace. If an organization has an existing Anthropic commitment, it can apply that commitment to the purchase. Rogo's listing invites prospective buyers to contact the team to find the right path for their organization.